A complete C# request for schema-shaped JSON from Claude (structured outputs with a raw JSON schema) sets four things: the model, a token limit, the user message and the output format. With `System.Text.Json`, `Anthropic` and `Anthropic.Models.Messages` imported, the Claude C# SDK gathers all four in `MessageCreateParams`:

```csharp
var parameters = new MessageCreateParams
{
    Model = Model.ClaudeOpus5_6,
    MaxTokens = 1024,
    Messages = [new UserMessageParam { Content = "..." }],
    OutputConfig = new OutputConfig { Format = new JsonOutputFormat { Schema = schema } },
};

var client = new AnthropicClient();
var response = await client.Messages.Create(parameters);
```

The variable `schema` stands for the raw schema dictionary, and `client.Messages.Create` sends the request.